**Q: My import script crashed on a usage row where `user_profile_id` was null. Bad data? Can I just drop it?**

The row is legitimate. When you group Usage and Cost Analytics API results by `user_profile_id`, the row with a null value collects two things: usage that named no user profile, and usage that's metered outside requests. Code execution container time is an example of the second kind.

Make the script accept a null ID rather than trying to match it to a Linked billing customer. You could store it under a label such as "no profile." Dropping it leaves that usage out of your totals, so keep it if the report should cover more than the per-customer rows. Linked billing, where customers pay for their own requests, is part of Claude Platform OAuth and is in beta.